Scapegoat is a plugin listed in the Claude marketplace under the description "Consistent code for Claude." According to its listing, every task passes through eight gates, and the plugin enforces hard lines, meaning rules that a change may not cross, such as "test first" and "nothing silent". The stated aim of these gates and hard lines is that the same nitpick is never said twice.